**Q: I'm new to serde_json. My Rust MCP client holds Claude's reply as raw JSON blocks, so how do I tell what kind of block each one is without panicking on a missing key?**

Read the block's `type` key through a small helper. The Rust client in the Model Context Protocol (MCP) client tutorial keeps Messages API content blocks as `serde_json::Value`s and defines this function:

```rust
fn block_type(block: &Value) -> &str {
    block
        .get("type")
        .and_then(Value::as_str)
        .unwrap_or_default()
}
```

`get("type")` looks up the key, `and_then(Value::as_str)` takes it as a string, and `unwrap_or_default()` supplies the default for `&str` when nothing was found. A block without a `type` therefore yields an empty string. The helper only borrows the block, so the raw value stays as the API sent it.